**MCP tasks in the cloud require claude.ai connectors**

MCP tasks are long jobs that a Model Context Protocol (MCP) server runs itself. In the cloud they work with claude.ai connectors that support them on protocol revision 2026-07-28. In Claude Code cloud sessions, servers that come from `.mcp.json` or from a plugin get no tasks, so a tool that works only as a task returns the server's error. Add a remote server as a connector instead.